Plan mode is the Claude Code permission mode in which Claude proposes its changes and you approve them before anything changes. Permission modes set how much Claude may do without asking. To use plan mode, press Shift+Tab until you see "plan", and then describe the change you want. Claude returns a full proposal before it touches a single file.